Before leaving for the evening, a researcher asks Claude in one terminal to tell her when a simulation session finishes. The next afternoon the simulation is still going, and she wonders whether Claude is still waiting on it.

It isn't. In Claude Code, Claude subscribes to an idle notice, the one-time signal that another session on the same machine finished a turn with nothing queued or exited, using the `SendMessage` tool's `notify_when_idle` input. The subscription has a time limit of 12 hours. When that much time passes with no notice, Claude Code drops the subscription and informs Claude, so Claude stops waiting. For a job that outlasts the window, she can ask Claude for a notice again. Idle notices need Claude Code v2.1.236 or later in both sessions.